**Decision guide: who claims work and what runs in the sandbox for self-hosted Claude Managed Agents**

Claude Managed Agents is in beta. When you host the sandboxes, three questions shape the setup.

**Does one process both claim and run sessions?**
If so, there is no secret to forward. The secret is the session credential that Anthropic can attach to a claimed work item. `ant beta:worker poll` without `--on-work` carries it through by itself, as does `EnvironmentWorker` with `run()` (Go: `Run()`). Once your code sits between claiming and running, forwarding is your responsibility.

**Should your own program do the claiming?**
`ant beta:worker poll --on-work` calls a script for each item. To claim from application code instead, choose an SDK poller, which polls the queue and hands you each claimed session while you start the sandbox.

| | Python | TypeScript | Go |
| --- | --- | --- | --- |
| Poller | `work.poller()` | `new WorkPoller()` | `environments.NewWorkPoller()` |
| Field on the item | `secret` | `secret` | `Secret` |
| Handler | `handle_item()` | `handleItem()` | `HandleItem()` |
| Secret argument | `work_secret` | `workSecret` | `WorkSecret` |

The argument is one delivery route. Setting `ANTHROPIC_WORK_SECRET` in the sandbox's environment is the alternative.

**Is the CLI worker enough inside the sandbox?**
An image can use `ant beta:worker run` as its entrypoint. Switch to an SDK entrypoint if the sandbox needs to serve custom tools or needs memory sync settings other than the defaults. That entrypoint constructs `EnvironmentWorker` and calls the handler in the table, which reads the same `ANTHROPIC_*` variables a spawn script forwards.